Before starting a course project, Grace, a systems administrator picking up development skills, begins creating a folder of sample PDFs and spreadsheets on her laptop. She assumes the document chatbot she is about to build will load its files from there.

She can skip that preparation. In the Model Context Protocol (MCP) chatbot project of the Claude Academy course "Claude with Amazon Bedrock", the documents are a collection of fake documents, and all of them are stored in memory rather than on disk. That applies to every type: PDFs, spreadsheets, text files and markdown files.

The reason is scope. In-memory storage keeps the project simple and focused on MCP concepts. The project's MCP server, whose two core tools read and update document contents, works on this in-memory collection.